A developer adding Claude account login to a time-tracking tool has created the app in the Claude Console and left every setting alone. Before configuring the login library, she needs to know which signature algorithm the incoming tokens will carry.

The answer is ES256. In Sign in with Claude, which is a Beta Service, Anthropic signs each ID token so that the app can confirm it is real, and ES256 is the default algorithm. Anthropic keeps using ES256 for an app until someone switches that app to RS256, the only other option, in the Claude Console.

Since nobody has made that switch for the time-tracking tool, its library must accept ES256. If the library expects RS256 but is able to verify ES256, she changes the library's algorithm setting. If it can't verify ES256, the app needs the Console switch to RS256.